Drift in a Claude Cowork task is easier to notice when there is an explicit line to compare against. If the prompt said "Only contracts that closed in Q3," a contract from another quarter stands out. If it said "Don't message anyone — draft only," any move toward sending is plainly outside the request. A limit such as "Only the 3 most recently updated files in this folder" also shrinks the work itself. Both benefits come from naming the bounds in the prompt.